**Cleaning up beta headers when upgrading Rust code**

Code still relying on the beta response shapes for the Files API or Skills should keep sending `files-api-2025-04-14` or `skills-2025-10-02`, written as strings, until the corresponding migration guide has been followed. Eight other values can simply be taken out of requests: `pdfs-2024-09-25`, `cache-diagnosis-2026-04-07`, `message-batches-2024-09-24`, `ce-user-management-2026-07-13`, `prompt-caching-2024-07-31`, `extended-cache-ttl-2025-04-11`, `token-counting-2024-11-01` and `token-efficient-tools-2025-02-19`. The cause was the breaking removal of deprecated beta header values in the Anthropic SDK for Rust, version 0.2.0, on 2026-12-16.